**Q: What triggers an `anthropic_access` event, and what doesn't?**

The trigger is a person viewing your data. Access Transparency, the Claude Platform feature that records Anthropic's access to your data, logs an `anthropic_access` event each time one of Anthropic's approved reviewers views it, provided Access Transparency covers that access. The events arrive in your Compliance API Activity Feed.

Anthropic's automated safety monitoring doesn't trigger one. Those systems check prompts and responses for misuse without anyone seeing the content, and the check produces no `anthropic_access` event.

Read the feed with one limit in mind: Access Transparency does not cover every piece of data in your organization, so the events describe only the access that falls within its coverage.